The Anthropic Console can improve a prompt automatically, refining it with what Anthropic calls advanced prompt engineering techniques. Anthropic names two situations where it considers the feature ideal. One is adapting a prompt that was originally written for a different AI model. The other is optimizing a prompt that someone wrote by hand.